**Worked example: launching a subscription box with the Subbly Ecommerce Toolkit**

A merchant wants to sell a build-your-own subscription box on Subbly, which the Subbly Ecommerce Toolkit plugin describes as a subscription commerce platform for subscription boxes, memberships and one-time products. The plugin is listed in the Claude marketplace and connects an AI assistant to Subbly. The launch can be split across three of its components.

**Step 1: define the offer.** Creating and changing what a Subbly store sells is the job of `subbly-catalog`. The merchant's box is a build-your-own bundle, and the component handles these alongside fixed bundles, with subscription boxes and kits among its examples. Subscription products, variants, plans and prices are in its scope too. Should the merchant later add a gift card or a one-time product, the same component applies.

**Step 2: write the storefront code.** The merchant wants a custom page where shoppers can add the box to their cart. The `subbly-cart-and-checkout` component helps write storefront code for the Subbly cart and checkout. That includes loading the hosted cart widget, SubblyCart.js, and using `useSubblyCart` to add items. Products, plans, variants, bundles and surveys can all be added this way, so the bundle and plan from step 1 are covered.

**Step 3: check the results.** Once the box is on sale, `subbly-store-insights` answers business questions from live data and changes nothing in the store. The merchant can ask about new signups, the count of active subscribers, cancellations and why customers cancel, revenue and paid invoices.